To score whether a retrieval augmented generation (RAG) pipeline gave the right final answer, one model can check another model's output against a reference. The checking model, called the judge, first writes its reasoning in `<explanation>` tags, then closes with `<is_correct>true</is_correct>` or `<is_correct>false</is_correct>`, all wrapped in `<content>` tags. This is the end-to-end evaluation from the Claude Cookbook's "Retrieval augmented generation" guide of July 2, 2024, whose recorded run paired Claude 3 Haiku as generator with Claude 3.5 Sonnet as judge.

```xml
<content>
<explanation>The Generated Answer is incorrect because ...</explanation>
<is_correct>false</is_correct>
</content>
```